**Is `timeout` in seconds in the Anthropic TypeScript SDK?**

*I want a one-minute limit on Claude API calls, so I wrote `timeout: 60`. Correct? And what's the default?*

The unit is milliseconds, so 60 means 60 ms. One minute is `60 * 1000`. Without the option, requests from `@anthropic-ai/sdk` time out after 10 minutes.

The value limits each attempt. Because the SDK retries timeouts, a call as a whole can last longer than the number you set. Put it on the client for a default, or in the second argument to override one request:

```typescript
import Anthropic from "@anthropic-ai/sdk";

const client = new Anthropic({ timeout: 60 * 1000 });

await client.messages.create(
  {
    max_tokens: 1024,
    messages: [{ role: "user", content: "Hello, Claude" }],
    model: "claude-opus-5-6"
  },
  { timeout: 120 * 1000 }
);
```